**`builtinBrowserBlockedDomains` and the resources a page loads**

`builtinBrowserBlockedDomains` names the sites from which a page in the built-in browser doesn't load images, styles, scripts, and data. In Claude Desktop on third-party (3P) version 20.3155.0 or later, a page loads these from any site that isn't on this list, and the page's scripts can send data to any such site too. Earlier versions differ when `builtinBrowserDefaultDomainPolicy` is `block`: they load these resources only from sites the policy allows. Until such devices update, admins also list the hosts that serve the resources in `builtinBrowserAllowedDomains`.